The narrowest platform determines which models can take an advisory agentic-loop token total everywhere. That platform is Microsoft Foundry (hosted on Azure), which supports three Opus models (Claude Opus 5.5, 5 and 4.8), two Sonnet models (Claude Sonnet 5.6 and 5.5) and Claude Haiku 5.5. All six also appear for the Claude API, Claude Platform on AWS, Claude Models on Google Cloud (Anthropic managed and Google managed) and Foundry (hosted on Anthropic). They are therefore the portable choices for task budgets, a Messages API beta.